**The delivery folder doesn't accumulate**

An astronomy club's observing planner has Claude draw five sky maps over several commands. The developer reads only the last command's result, expecting all five, and finds one.

The Claude API's code execution tool has no shared outbox. Each `bash_code_execution` call (one shell command) receives a new, empty directory, exposed as `$OUTPUT_DIR`. When that command completes, the files at the directory's top level are captured and returned as `file_id` entries in that result's `content` list. Files anywhere else, including subfolders, aren't returned.

The planner should gather IDs from every result. In the Python SDK:

```python
file_ids = []
for item in response.content:
    if item.type == "bash_code_execution_tool_result":
        if item.content.type == "bash_code_execution_result":
            for block in item.content.content:
                file_ids.append(block.file_id)
```

Each ID can then be downloaded with the Files API.